Before a connector creates an account for someone arriving from Claude's approval page, it shows them its privacy policy and its own terms, and this happens only once two lookups have found nothing. The authorization server searches first by the identifier `sub` and next by email address, where a matching address can mean the person must log in first. Earlier still, it locates Claude's saved request through the `state` it sent, checks `iss` on the callback, exchanges the code and validates the ID token. In the beta for signing in with Claude, this sequence is the step of signing the person in.